# Connecting Claude Code to the tools around your code

Much of a developer's context lives outside the repository, in chat threads, data warehouses and error trackers. Claude Code reaches these tools through MCP servers, which are integrations that connect Claude to an existing tool. With them, Claude can search Slack, run BigQuery, grab Sentry logs and more. A server is added with the `claude mcp add` command or through the `"mcpServers"` block in `settings.json`.

Bug fixing benefits directly. Once the Slack MCP is enabled, a developer can paste a bug thread into Claude Code and say only "fix", with no context switching. The same hands-off style works for a broken build: "go fix the failing CI tests" states the goal and leaves the method to Claude. For trouble in a distributed system, the developer can point Claude at docker logs.

MCP is not the only route to data. Claude Code can use the `bq` CLI to pull and analyze metrics on the fly, with a BigQuery skill (a workflow saved as a `SKILL.md` file) kept in the codebase. Any database with a CLI, an MCP or an API can be handled the same way.

Integrations also appear in scheduled work. The `/schedule` command takes a plain-language description of a cloud job, and that description can name an MCP to use:

```
/schedule a daily job that looks at all PRs shipped since yesterday and updates our docs based on the changes. Use the Slack MCP to message #docs-update with the changes
```

Scheduled cloud jobs are off by default, and an organization's policy may disable them.